Claude API limits come in two enforced forms, spend limits and rate limits, and both exist to prevent misuse and manage capacity. A spend limit is the maximum monthly cost for API usage. A rate limit is the maximum number of requests per minute (RPM) and tokens per minute (TPM). Both kinds belong to a usage tier, the level on which an organization is placed automatically.